Reasoning that one model skips can be read again later in the same Claude API conversation. When a history moves from Claude Fable 5.1 to Claude Opus 5.5, the Fable 5.1 thinking blocks are not read, because Opus 5.5 can't use them. Once the conversation returns to Fable 5.1, that model regains its own blocks and also reads the one that Opus 5.5 added in between. The feature behind this round trip is preserved thinking.